# How Claude Code Finds a Plugin's Commands and Agents

A Claude Code plugin describes itself in a manifest, the file `.claude-plugin/plugin.json`. Two of the manifest's fields, `commands` and `agents`, name additional directories or files where command definitions and agent definitions live.

The `commands` field accepts a single string or an array of strings, and its default is `["./commands"]`. An array suits a plugin whose commands are spread over several folders:

```json
{
  "commands": [
    "./commands",
    "./admin-commands",
    "./experimental-commands"
  ]
}
```

Paths listed here supplement the default `commands/` directory and do not replace it. The manifest reference in Anthropic's plugin-dev plugin names three uses: organizing commands by category, separating stable commands from experimental ones, and loading commands from shared locations.

The `agents` field has the same format, with a default of `["./agents"]`. A value such as `"./specialized-agents"` points to extra agent definitions. Its listed uses are grouping agents by specialization, keeping general-purpose agents apart from task-specific ones, and loading agents from plugin dependencies.

Loading follows a fixed order. Claude Code first scans the default locations, which are `./commands/`, `./agents/`, `./skills/`, `./hooks/hooks.json` and `./.mcp.json`. It then scans the custom paths given in the manifest's `commands` and `agents` fields and the files given in its `hooks` and `mcpServers` fields.

The results of both passes are merged. Components from every location load, all discovered components register, and nothing is overwritten. When names conflict, the result is an error.